A Java release tool at a shipping-container manufacturer shows a passing check beside the Claude warranty add-on seconds after a Git synchronization. Staff still have the previous build, and the developer doubts the result.

The tool is reading the wrong object. In the Plugins API for Claude Enterprise organizations, a version stored by a Git synchronization or saved in claude.ai might wait for its content scan, stored but not yet served to members. During that wait, the plugin's own `content_scan` (`contentScan` in Java) does not describe the waiting version. Storing that version might not change the plugin's `updated_at` (`updatedAt` in Java) either, so the timestamp is no reliable signal.

The waiting version's scan result is on the version itself, which is normally the newest one. The tool should take `latest_version_id` from the plugin and request `GET /v1/organizations/plugins/{plugin_id}/versions/{version}` with an Enterprise Admin API key that has `read:plugins`.